# Design Note: Two Shapes of List Call for an Admin Tool (Anthropic Go SDK)

An admin tool written in Go shows an organization's RBAC (role-based access control) roles, plugin marketplaces and per-plugin details. The Anthropic Go SDK list methods that it needs all send GET and return `*pagination.PageCursor[T]`, a page type generic over the item type `T`. They fall into two shapes, so the tool has two wrappers.

**Organization-wide lists take `(ctx, query)`.**

- `client.Organization.RBACRoles.List` reads /v1/organizations/rbac_roles with `anthropic.OrganizationRBACRoleListParams`, and `T` is `anthropic.RBACRole`.
- `client.Organization.PluginMarketplaces.List` reads /v1/organizations/plugin_marketplaces with `anthropic.OrganizationPluginMarketplaceListParams`, and `T` is `anthropic.PluginMarketplace`.

**Lists under a parent take `(ctx, parentID, query)`.**

- `RBACRoles.Permissions.List` needs a role ID. It reads /v1/organizations/rbac_roles/{rbac_role_id}/permissions with `anthropic.OrganizationRBACRolePermissionListParams`, and `T` is `anthropic.RBACRolePermission`.
- `Plugins.InstallationSettings.List` needs a plugin ID. It reads /v1/organizations/plugins/{plugin_id}/installation_settings with `anthropic.OrganizationPluginInstallationSettingListParams`, and `T` is `anthropic.PluginInstallationSetting`.
- `Plugins.Shares.List` needs a plugin ID as well. It reads /v1/organizations/plugins/{plugin_id}/shares with `anthropic.OrganizationPluginShareListParams`, and `T` is `anthropic.PluginShare`.

**Detail views cannot share one wrapper.** `RBACRoles.Get(ctx, rbacRoleID)` has no params argument and returns `*anthropic.RBACRole` from /v1/organizations/rbac_roles/{rbac_role_id}. `PluginMarketplaces.Get(ctx, marketplaceID, query)` requires `anthropic.OrganizationPluginMarketplaceGetParams` and returns `*anthropic.PluginMarketplace` from /v1/organizations/plugin_marketplaces/{marketplace_id}.

**Editing differs as well.** The marketplace view gets an edit action backed by `PluginMarketplaces.Update`, a POST to the same item path with `anthropic.OrganizationPluginMarketplaceUpdateParams` that returns `*anthropic.PluginMarketplace`. The role view is read-only, because the methods on `RBACRoles` are `Get` and `List`.